**Q: Setting up my first CI job for Anthropic's `ant apply`. What working directory and what path arguments does it need?**

Set the working directory to the one that holds `claude-lock.json`, normally the repo root. That file is where `ant apply` records the IDs of your Claude Managed Agents resources.

For arguments, name the resource directories your project actually has. A project with only agents and environments passes those two:

```sh
ant apply --dry-run agents environments
```

Avoid `.`, since a walk of the whole repo also applies look-alike files elsewhere in it, for example a conda `environment.yml` or a Kubernetes `deployments/` folder. Use `--dry-run` on pull requests and `--yes` only on push to the default branch.